Leaving `prefix_mismatch_behavior` unset in order to collect `thinking_mismatch_allowed` entries, the record-only way to find history edits, stops working after a move to Claude Fable 5.2 or Claude Mythos 5.2. There, a history edited ahead of a replayed thinking block is rejected with a 400, just as in `"error"` mode, and adding or omitting the beta header changes nothing. Claude Fable 5.1 might or might not return that 400. The difference is that these two newer models enforce the Claude API's prefix check for all accounts.